HTTP status 529 from the Claude Messages API (`POST /v1/messages`, beta) can come with a specific code that names the error. To find it, parse the response body and read `error.details.error_code`. Two values go with 529 on this endpoint: `resumption_token_check_unavailable` and `compaction_unavailable`. If a failure instead appears partway through a stream, there is no status to match on, so identify it by `error.details.error_code` when present and by `error.type` otherwise.